`content`, the required array inside a Claude Messages API `search_result` block, may hold more than one text entry. All entries fall under the block's one `source` and `title`. Here a guide is divided by topic:

```json
{
  "type": "search_result",
  "source": "https://docs.company.com/api-guide",
  "title": "API Documentation",
  "content": [
    { "type": "text", "text": "Authentication: All API requests require an API key." },
    { "type": "text", "text": "Rate Limits: The API allows 1000 requests per hour per key." },
    { "type": "text", "text": "Error Handling: The API returns standard HTTP status codes." }
  ],
  "citations": { "enabled": true }
}
```

The authentication, rate limit and error handling passages are three blocks of one result.